In the Renewal Watcher template (anthropics/claude-for-legal), `deadline-calculator` reads the escalation matrix in the team's playbook to decide whether to set `escalation_needed: true` and whom to route to. The `escalation-flagger` skill is loaded in `alert-writer`, the worker that writes the report, for formatting. Before scheduled runs are enabled, the README says to confirm that the matrix reflects current approval authority, such as who signs off on letting an auto-renewal lapse and who signs off on a renegotiation above a dollar threshold.